**Q: Not all idles seem equal. In a Claude Managed Agents session with async tools (Python SDK), which `session.status_idle` lets my function return, and do old ones count?**

Check `stop_reason.type`. At `requires_action`, keep reading. Any other idle finishes the turn, and so does `session.status_terminated`:

```python
if event.type == "session.status_idle":
    return event.stop_reason.type != "requires_action"
return event.type == "session.status_terminated"
```

Old idles must not count. A client that replays the session history on each connection will meet idles from previous turns, and one of those would end the new turn at once. Add them to `seen`, your set of handled event IDs, before sending the new `user.message`:

```python
for event in client.beta.sessions.events.list(session.id, types=["session.status_idle"]):
    seen.add(event.id)
client.beta.sessions.events.send(session.id, events=[message])
```

Don't wait for an idle before answering tool calls, because a waiting call might never produce one.